**Q: Can someone with the Claude Tag Admin permission manage the credentials and repos that Claude uses in Slack, or is that still an Owner job?**

They can. Claude Tag groups that kind of access into bundles, and a Claude Tag admin (on the Enterprise plan, a member whose custom role includes **Claude Tag Admin**) can create and edit them. That covers a bundle's credentials, domain entries, repository grants, and plugins. The admin can also attach a bundle to the organization, to a workspace, or to a single channel.

One related piece stays with Owners: channel name patterns and the bundles on them are outside the permission. Installing the Claude GitHub App is also separate and needs an owner of your GitHub organization.